**Pre-call briefs from Claude Tag**

Claude Tag can prepare a brief ahead of a call. Working in a channel with a connected CRM, it merges the CRM record with what the team has said in the channel and produces a single brief. Claude posts that brief in a thread, and people can ask follow-up questions in the same thread. Claude Tag is the @Claude that a team adds to its channel.